Usage statistics and other productivity data from Claude Code may be retained even when the organization has zero data retention (ZDR). That category of data is exempt from ZDR under one condition, which is a setting in Claude Code itself. The exemption takes effect when metrics logging is enabled in Claude Code.